**My own functions versus MCP server tools in Claude Managed Agents**

*I have an internal order lookup function, plus an MCP server we already run. I assume I wrap both as custom tools and Claude executes them for me?*

Two corrections. Claude Managed Agents (beta) does support custom, user-defined tools alongside its built-in ones, but Claude doesn't execute them. Your application runs a custom tool separately and sends the result back, and Claude uses that result to carry on with the task. That model suits your order lookup function.

The MCP server takes a different route. To give an agent tools that come from an MCP server, use the MCP connector instead of defining them as custom tools.